Before pasting firewall commands onto a k3s node, the developer of a trivia-question generator wonders whether they fit the machine as written. The commands block pings from the sandbox pods of self-hosted Claude Managed Agents on Kubernetes, and their `-i veth+` option has to name the node's own interfaces.

Run `ip link` on the node. Normally, swap `veth` for the prefix of the pods' interfaces. When those interfaces have a `master`, its name replaces all of `veth+`, plus sign included. With `cni0` on k3s, the rules become:

```bash
iptables -w -t mangle -I PREROUTING 1 -i cni0 -p icmp --icmp-type echo-request -j DROP
ip6tables -w -t mangle -I PREROUTING 1 -i cni0 -p ipv6-icmp --icmpv6-type echo-request -j DROP
```

Apply them on each sandbox node and at every boot, then ping between two sandbox pods and look for `100% packet loss`.